# Support reply: sourced news briefs as JSON

**The question.** "We build news briefs with the Claude API and want JSON with a citation on every claim. Turning on citations gave us a 400. Web search ran fine, but no citations came back. Should we prefill an opening brace to steer the format?"

**The reply.** All three points concern JSON outputs, the structured outputs feature that makes Claude's response follow your schema. The schema belongs in `output_config.format`. That field needs no beta header and is the successor to the deprecated `output_format` field from the beta, so your request is set up in the current way.

The 400 is expected. The citations feature works by placing citation blocks between stretches of text, and a response bound by strict JSON schema constraints conflicts with that interleaving. The API therefore rejects any request that enables citations while `output_config.format` is set.

Web search is treated differently. Combining it with JSON outputs produces a successful request, which is why you saw no error, but the JSON that comes back contains no citations. Because web search is a server tool, read the JSON from the last `text` block: an earlier block can hold text or JSON that Claude wrote around the search. In Python or TypeScript, call `client.messages.create()` for these requests, since the parse helpers read the first `text` block.

Drop the prefill idea. Message prefilling, where you write the beginning of Claude's response yourself, can't be used in a request that has JSON outputs.